Hannah had copied her tool-calling loop three times, once per agent role in a parts-ordering assistant, and the copies were drifting apart.

The Claude Cookbook's async multi-agent orchestration recipe (Anthropic Python SDK, asyncio) runs every agent through one function: `run_agent(hub, name, system, first_user_turn, tools=None, extra_dispatch=None, max_turns=20)`. It is a standard tool-use loop over `client.messages.create` with `max_tokens=2048`. Calls to `send_message` and `wait_for_message` are dispatched against `hub`, the shared message store. Other tools go through `extra_dispatch`, a dict from tool name to async handler. With `LOOKUP_PART` as her own tool definition and `BASE_TOOLS` as the two messaging tools:

```python
async def lookup_part(block):
    return f"looked up {block.input}"

await run_agent(
    hub,
    "buyer",
    system="You order parts.",
    first_user_turn="Find part 4410.",
    tools=BASE_TOOLS + [LOOKUP_PART],
    extra_dispatch={"lookup_part": lookup_part},
)
```

If Hannah forgets the handler, the tool result is "error: no dispatch for lookup_part".